**Running the poller in the spawn-script setup**

`ant beta:worker poll --on-work ./spawn.sh` is the host command that puts a spawn-script setup for Claude Managed Agents (beta) into operation. It belongs to the self-hosted pattern in which every session gets a fresh sandbox. The process it starts is a poller: it claims work and invokes `spawn.sh`, a script you write, once for every work item it claims. Each invocation launches one sandbox for one session and forwards that session's details into it.

```bash
ant beta:worker poll --on-work ./spawn.sh
```